A data analyst has a charting demo that he wants to share in Anthropic's anthropics/claude-code-playground repository. To make it convincing, he loaded it with a real customer's records, and his draft README includes a table of scores from an internal evaluation.

Both have to go. Contributors work through the pre-flight checklist in `_template/PREFLIGHT.md` before opening a pull request, and one of its items reads: "No customer data, internal metrics, internal benchmarks or evaluation results."

The customer records fall under the first category and the score table under the last. Internal usage metrics or internal benchmark numbers would be barred in the same way. He removes the records and the table from the entry. If he were unsure whether some remaining figure counted, the checklist tells him to stop and ask, since any item that is not a clear yes calls for that.